A genealogy app calls Claude from many modules. Each call site has copy-pasted code that runs ahead of the request, plus more that inspects the reply, and the copies have drifted apart.

SDK middleware replaces that duplication. It lets a developer run their own code at two points: before the SDK sends each request and after the response arrives.

Client-side fallback is built on this mechanism. It is beta middleware for the Messages API, set once on the client, that retries a refused request on the next listed model. The Python, TypeScript, C#, Go, Java, PHP and Ruby SDKs have it. In Python it goes in the client's `middleware` list:

```python
from anthropic import Anthropic, BetaRefusalFallbackMiddleware

client = Anthropic(
    middleware=[BetaRefusalFallbackMiddleware([{"model": "claude-opus-4-8"}])],
)
```

It then handles the calls that this client makes to the beta Messages methods, such as `client.beta.messages.create`.